**A self-linked test profile stops working after Testing**

While an OAuth app has the status **Testing**, a user profile can be linked to the same Claude organization that owns the app, and that link works. Once the app has any other status, the link no longer works. The remedy is to point the Claude API request at a profile belonging to a customer. For an organization that Anthropic limits to billing customers under Claude Platform linked billing (beta), billing such a self-linked profile can produce HTTP `403` with the error code `linked_billing_required`.